**Newer model, higher price, I'd guess. Is fast mode on Claude Opus 5.5 more expensive than on Claude Opus 5?**

It is cheaper. Fast mode is priced at $8 / $40 on Claude Opus 5.5, against $10 / $50 on Claude Opus 5.

The setup is lighter on the newer model as well. Claude Opus 5.5 needs no beta flag for fast mode. On Claude Opus 5, fast mode is a research preview on the first-party Claude API, and Messages API requests must include beta `fast-mode-2026-02-01`. If your code serves both models, attach that beta for Claude Opus 5 requests; Claude Opus 5.5 requests can go without it.